# Canceling asynchronous calls in the Anthropic Java SDK

Asynchronous API methods in the Anthropic Java SDK (anthropic-sdk-java) return a `CompletableFuture`. Version 3.19.0, released on 2026-12-09, changed what happens when a caller gives up on one.

**Plain requests.** Before 3.19.0, a canceled future left its HTTP request running to completion in the background. The release made cancellation abort the request in flight, stop further retries, and close a response that still arrived. Canceling a future derived from the original gained the same effect, as did closing an `AsyncStreamResponse` or `AutoPagerAsync` that was still waiting for its response. This behavior needs Java 9 or later. Two calls were not covered: `orTimeout` and `completeExceptionally` still leave the request running.

**Stream completion.** The same release began calling a handler's `onComplete` when the `AsyncStreamResponse` is closed before its response arrives. It also made canceling the future from `onCompleteFuture()` close the `AsyncStreamResponse` or `AutoPagerAsync`, which had previously run on to its end.

**Message threads.** A thread keeps its messages in `messages()` and advances one turn at a time. On a `BetaMessageThreadAsync` or `StructuredBetaMessageThreadAsync`, 3.19.0 made two actions end the current turn: canceling the future that `send` returns, and closing the stream of `sendStreaming` before its response arrives. The turn's messages are dropped from `messages()` and the next turn can be sent right away, unless the reply arrives at the same moment. Earlier versions kept the turn in progress until the response came and then recorded the reply. Java 9 or later is required here too.